**Q: Claude used to jump in on posts in one of our Slack channels, but it seems to have stopped reading that channel. How do we get it back?**

Mention it. In a Slack channel that Claude Tag has stopped reading, post a message that includes `@Claude`. The mention does two things: Claude replies to that message, and it starts reading the channel again.

Reading the channel doesn't mean answering everything. Claude picks up untagged posts when it judges a reply is warranted, and it may stay silent on a post that doesn't specify a need or on a task a teammate has already claimed.